**Setup isn't open for this organization yet** is a status that Anthropic's Verification Portal can show on an Enterprise Frontier Safeguards (EFS, in beta) application filed from a software vendor's link. It reports an approval: the company passed the review. The obstacle is the particular Claude organization, which can't accept the terms. The next step for the applicant is to click **Contact support**.